A hotel chatbot's Rust test suite calls Claude for real, so the reply can't be fixed in advance. The developer has started writing a fake HTTP server to return canned answers.

The Claude API Rust SDK (the `anthropic` crate, in beta) ships a mock for this purpose. It is enabled as a dev dependency with the `test-util` feature:

```bash
cargo add --dev anthropic --features test-util
```

A test creates a `MockHttpClient`, queues the reply it wants with `push_message`, and obtains a client from the mock:

```rust
let api = anthropic::transport::mock::MockHttpClient::new();
api.push_message(Message::mock("Hi"));
let client = api.client();
```

`Message::mock("Hi")` is the canned reply. The test passes `api.client()` to the chatbot code under test in place of the real client.